**Pull request description: move the floor-plan annotator off Claude Sonnet 4.5**

This change points our Messages API annotator, which reads floor-plan images, at Claude Sonnet 5.6. We call the model through Claude Models on Google Cloud (Google managed).

*Request changes*

- The thinking budget is gone, and an effort level replaces it.
- `temperature` and the other sampling parameters are removed.
- Forced tool use becomes `auto` with strict tools.
- The assistant prefill is replaced. Thinking budgets, sampling parameters, prefill, and forced tool use all return errors on Claude Sonnet 5.6.
- The `output_format` parameter is replaced, a step listed only for Claude Sonnet 4.5 and Claude Haiku 4.5.
- The unneeded beta headers `context-1m-2025-08-07` and `interleaved-thinking-2025-05-14` are deleted.

The effort setting in the request body now reads:

```json
{"output_config": {"effort": "medium"}}
```

*Code around the request*

- The tool input parser was rechecked. That check, the prefill step, and the header cleanup apply to Claude Sonnet 4.5, Claude Sonnet 4, and Claude Haiku 4.5.
- The helper that rescales image coordinates is updated.
- Stored conversations replay through the account that produced them.

*Deployment*

- Regional endpoints on Google Cloud are replaced.
- We have no Priority Tier commitment. A team that has one would plan capacity without Priority Tier.

*For reviewers*

We budgeted for more text and image tokens and compared token usage on a few whole requests. Teams leaving Claude Sonnet 4.6, Claude Sonnet 4, or Claude Haiku 4.5 share the thinking budget, sampling, forced tool use, replay, token budget, coordinate, endpoint, and Priority Tier items.